**There's an `input_transformations` field in a Claude Sonnet 5.6 response. What is it telling me?**

It reports which thinking blocks the API removed from your input. Claude Sonnet 5.6 checks that nothing before a returned thinking block has changed. If the request sets `prefix_mismatch_behavior` to `"drop_block"` (inside `thinking.block_binding`, with the `thinking-binding-controls-2026-08-01` beta header), the API drops the blocks that fail this check and lists them in that array. Look for it at the top level of the Messages API response. The Java and PHP SDKs call it `inputTransformations`, and the C# and Go SDKs call it `InputTransformations`. Dropping blocks can raise output tokens, so `"drop_block"` is meant as a stopgap.